The Friday forecast is a Claude Cowork workflow demonstrated in Anthropic's webinar "How Anthropic's sales team run their week with Cowork." It pulls from two systems, Salesforce and BigQuery, and produces the forecast in the format that leadership already expects. The webinar's speakers, Travis Bryant and Brittney Tong of Anthropic's sales team, include it among the workflows they use every week.